**Turning idle compaction off in Claude Code**

Amara is a graduate student who leaves a Claude Code session open while she runs lab experiments. She returns to find a notice that the conversation was compacted during her absence, and she would prefer that it stay as she left it.

The feature is idle compaction, and Claude Code 2.1.302 gave it a visible switch. That release added an `Idle compaction` row to `/config`, the configuration command:

```
/config
```

Amara opens `/config`, finds the `Idle compaction` row and turns it off. The same row turns it back on if she changes her mind for a later project.

She does not have to memorize the location. Since 2.1.302, the notices shown after an idle compaction say how to turn it off.